**Top effort levels on Claude Opus 5 need thinking left on**

Raising a Claude Opus 5 request to effort `xhigh` or `max` can turn a working Claude API call into a 400 error if that call also switches thinking off. The two highest levels of `output_config.effort` cannot be paired with disabled thinking on this model. One fix is to bring effort back to `high` or below. The other is to remove the conflicting setting, `thinking: { type: "disabled" }`, which returns Claude Opus 5 to its default of adaptive thinking.